`./workshop breakout account-intelligence` is the command that runs the account-intelligence breakout of Anthropic's Agent SDK workshop, found in the anthropics/agent-sdk-workshop repository.

```
./workshop breakout account-intelligence
```

The breakout's default task is account A-2201, Pelledryn Data Sciences. That account is the exercise's edge case: its usage metrics look healthy while its executive sponsor is leaving, and the agent running on the starting prompt should flag the sponsor risk.